A successful submission does not prove that an organization qualifies. Anthropic's application site can take in a request for something the organization won't be able to use, which is why limits deserve a look beforehand. HIPAA readiness being on rules an organization out, and use beyond internal purposes needs Anthropic's approval to offer the feature to customers. The site is the Verification Portal, and the feature is Enterprise Frontier Safeguards (EFS), in beta.